Management Team is the third section of the Task 1 (Company Research) report in the initiating-coverage skill, which belongs to the equity-research plugin in Anthropic's financial-services GitHub repository. Its template gives each of 3-4 key executives a biography of 300-400 words, placed under a line with the person's name and title. A governance section comes after the bios.

```
3. MANAGEMENT TEAM (1,000-1,400 words)

[Name], [Title]
[300-400 word bio]

[Repeat for 3-4 key executives]

[Governance section]
```